**Got my key. Do I have to pass it to the Claude SDK by hand, or can it find the key itself?**

It can find the key itself. Both the SDK and the CLI automatically read your Developer API key, the secret for calling the Claude API, from the `ANTHROPIC_API_KEY` environment variable. Set it in bash like this, replacing the placeholder with your full key:

```bash
export ANTHROPIC_API_KEY="sk-ant-..."
```

This command covers the current shell session only. To have the variable set in every new shell, or to set it on Windows, see "API key" on the CLI authentication options page.